Shared channel posts and artifacts intended for a wider audience must never contain customer contact details under the rules of Anthropic's small-business plugin. Such details travel only where the skill's step directs them, which is either the CRM of record or a draft addressed to the same customer. The plugin sets this limit in `small-business/shared/personal-data.md`, in the anthropics/knowledge-work-plugins repository on GitHub.